`docs_search_prefect` and `docs_get_release_notes` are the two documentation tools in the Prefect plugin for Claude. They serve the plugin's ability to search current Prefect documentation and release notes. Both appear among the 15 tools in the plugin's marketplace listing, and like the plugin's other hosted tools they are read-only.